**Worked example: the external ID for one customer's EFS bucket**

A company offers Claude to its own customers, and one customer holds an Amazon S3 bucket for Enterprise Frontier Safeguards (EFS). The customer deploys the CloudFormation stack with the company's Anthropic organization id as `OrganizationId` and with `uprof_011CZkZCu8hGbp5mYRQgUmz9` as `UserProfileId`. What must Anthropic present before it can write retained data?

**The role.** Role names are built from the stack's 20-character RoleDigest value. Writing goes through `anthropic-efs-${RoleDigest}-ingest`. Its siblings include `-read`, `-maintenance`, `-media-erasure` and `-verify`, the last for "Test setup" and later checks.

**The caller.** The ingest role trusts AWS account `804820989669` alone. The calling principal's ARN must match `role/anthropic-storage-broker-*`, and its `aws:PrincipalOrgID` must be Anthropic's AWS organization ID. Anthropic's review-only copy of the template shows `o-xxxxxxxxxx` in place of that ID and must not be deployed. Deploy the file that the Claude Console provides.

**The external ID.** The trust policy chooses between two forms:

```yaml
sts:ExternalId: {"Fn::If": [HasUserProfileId, {"Fn::Sub": "anthropic-efs:${OrganizationId}:${UserProfileId}"}, {"Fn::Sub": "anthropic-efs:${OrganizationId}"}]}
```

This stack has a user profile ID, so the required value is `anthropic-efs:<OrganizationId>:uprof_011CZkZCu8hGbp5mYRQgUmz9`. With `UserProfileId` left empty, the value would be `anthropic-efs:<OrganizationId>`, and the roles would accept calls made for the whole organization, which can include the company's other customers.

**The result.** After assuming the role, Anthropic may call `s3:PutObject`, `s3:AbortMultipartUpload` and `s3:ListMultipartUploadParts` under `slab/`, `media/`, `safeguards-data/slab/` and `safeguards-data/media/`. It may also call `kms:GenerateDataKey` and `kms:Decrypt` on the bucket's key through S3. The ingest role cannot read or delete objects.